**Update External Key in the Claude API**

Update External Key is the Claude API endpoint at `POST /v1/organizations/external_keys/{external_key_id}`. It performs a partial update on an external key config, which is an organization's CMEK (customer-managed encryption key) configuration. Only the fields present in the JSON request body are changed. Any field left out of the body keeps its current value, so a request that sends just `display_name` renames the config and leaves `geo` and `provider_config` as they were.

```
POST /v1/organizations/external_keys/{external_key_id}
```